A team sorting short support tickets with the Claude Messages API may decide that the task needs little reasoning and look for an off switch. The recommended order is to reduce effort first, which makes Claude think less readily and less deeply. Removing thinking entirely comes second, and it is limited to a few Claude models. On models that accept the value, the way to turn off thinking is `thinking: {"type": "disabled"}`.